# Upgrade notes: response parsing after moving from `web_search_20250305` to dynamic filtering

Dynamic filtering lets Claude write and run code that filters web search results before they enter the context window. In the Claude Messages API it comes with `web_search_20260209` and later versions, on Claude 4.6 and later models and Claude Mythos Preview. Microsoft Foundry and Claude Models on Google Cloud (Google managed) offer only `web_search_20250305`. The newer versions are not eligible for Legacy ZDR, EFS ZDR or HIPAA readiness by default; setting `"allowed_callers": ["direct"]` turns dynamic filtering off.

**What the parser can keep**

- Each search begins with a `server_tool_use` block named `web_search`, holding `"input": {"query": "..."}`.
- The block's `id` reappears as `tool_use_id` on the matching `web_search_tool_result`.
- `usage.server_tool_use.web_search_requests` reports the number of searches.

**What the parser must add**

- The response also contains result blocks from the code execution tool.
- Each nested `server_tool_use` and `web_search_tool_result` pair has a `caller` field that identifies the code execution call behind the search.
- On `web_search_20260318` and later, `"response_inclusion": "excluded"` drops those nested pairs when a completed code execution call in the same response consumed the result. The default is `"full"`.

**How search limits show up**

Two error codes concern search volume. `too_many_requests` signals an exceeded rate limit, and `max_uses_exceeded` signals that the maximum number of web search tool uses was passed. The second code appears in the `web_search_tool_result` when Claude calls web search directly more times than `max_uses` allows. When the extra calls come from code execution, the code execution run ends with an error, so an alert that looks only for `max_uses_exceeded` in search results needs a second check.